**`max_tokens` and the closing note: two measures for high-effort Claude Fable 5.1 requests**

`max_tokens` is the first thing to adjust when Claude Fable 5.1 produces a long deliverable at `xhigh` or `max` effort. Its value has to leave room for the model's thinking together with its reply, so the expected reply length alone is too small a basis. The second measure is Anthropic's note about the token limit, appended to the end of the user message. On prose and code requests, that note makes the thinking much shorter. Both measures apply to the same request.